Model preferences for tools and a comprehensive set of tool annotations were two topics on the first discussion agenda of the Model Context Protocol (MCP) Tool Annotations Interest Group, chartered on 2026-04-20. Both existed then only as Draft specification proposals. The first topic belongs to SEP-2417, "Model Preferences for Tools", authored by @ProductOfAmerica, and the second to SEP-1984, "Comprehensive Tool Annotations", authored by @sambhav.